**I can see usage stats for a Claude plugin I built, but not for one a teammate shared with me. Is that a bug?**

That's how it's designed. On Team and Enterprise plans, a plugin's page can show how much your organization uses it, through figures such as **Adoption** (people who used it in the last 30 days) and **Activity** (runs in the last 30 days). Those two kinds of plugin are handled differently.

For a plugin you made, the page shows the figures for its published copy, provided that copy is live in your organization. For a plugin someone shared with you, the page doesn't show the organization figures.